To show which integrations really work, setup for the regulatory-legal plugin marks each one with a symbol. A ✗ means the integration was not found, and the line states which manual alternative the feature falls back to and how to connect. A ⚪ means configured but not verified; it applies when no test is possible, and a one-line how-to sends the user to their MCP settings. A ✓ means connected and tested. The three-state report is specified by the cold-start-interview skill in anthropics/claude-for-legal.